Claude Tag, which answers questions in Slack from connected docs or from a channel's history, always returns two things: the answer and the source that the answer came from. Because the source is included, the person who asked can open what Claude read. This holds for policy lookups, document checks and questions about earlier channel decisions alike.